Greg, a newly retired mechanic, typed "help with garden" into Claude, got a general answer, and closed the window unconvinced.

Anthropic offers four tips for getting started with Claude, and they fit his case. Start simple: begin with straightforward questions to get familiar with how Claude responds, such as when to plant tomatoes. Be specific: the more specific the request, the better Claude can assist, so Greg could give the size of his plot and how much sun it gets. Iterate: refine the prompt, which is the message sent to Claude, or ask follow-up questions when the first answer misses. Explore: try different types of tasks, ranging from basic questions to using Claude as a collaboration partner on more involved projects, such as planning a full season of planting.